Plain YAML files and one command, `kubectl apply`, are how a ferry operator's platform engineer rolls out every service. He wants Claude to reach the crew rostering tool and hopes that the installed software will handle certificates unaided.

His deployment method settles the certificate question for MCP tunnels in Claude Enterprise. Deploying the tunnel stack with `kubectl apply` or Kustomize calls for your own certificates, and it requires your own server certificate. Supplying only a certificate authority (CA) and leaving the server certificate to the stack's setup component doesn't meet that requirement.

So he creates the CA, has an Owner (Owner or Primary Owner) add it in claude.ai, and issues the server certificate for the stack's proxy. The CA key stays in his own certificate system, and he checks and renews the server certificate. The Set up with Helm page also covers `kubectl apply` and Kustomize.